**`plugin_name` and `qualified_plugin_name` in Get Plugin Usage**

Each row from the Claude API's Get Plugin Usage endpoint (`/v1/organizations/analytics/plugins`) has two name fields. `plugin_name` is a string that gives the name of the plugin. `qualified_plugin_name` joins the plugin name and the marketplace name, as in `serena@claude-plugins-official`. The qualified form is typed as string or null, and it is null whenever it isn't known, while `plugin_name` is typed as a plain string.